Omar set up chat alerts for his scripted agent, expecting a ping when it sat idle or finished signing in. Neither ping ever came, and he has spent an hour re-checking his webhook address.

The cause is how `Notification` hooks work in the Claude Agent SDK. Claude Code emits types such as `idle_prompt`, `auth_success` and `elicitation_dialog` from interactive UI, and SDK sessions don't run that UI, so those types don't reach his callback.

The types that do trigger the hook in SDK sessions are `elicitation_complete`, `elicitation_response`, `plugin_notification` (when a mod calls `$.ui.notify`) and `permission_prompt`. The last one fires once a permission request has waited about six seconds on the `canUseTool` callback, and it requires TypeScript Agent SDK v0.3.233 or later, or Python Agent SDK v0.2.139 or later. Omar should design his alerts around these four.